**Q: When Claude in Slack doesn't do something I asked, can I tell why? Also, it seems quicker at looking things up lately.**

Both observations match Claude Tag improvements in the Claude Code 2.1.268 release notes, dated September 10, 2026. When an action is blocked, Claude says which of three things stopped it: a permission check, its own decision to confirm first, or missing access. For speed, Claude Tag began running several read-only lookups at once instead of one after another. Those lookups include searching Slack, reading a thread and finding people, and running them together was described as improving reply speed.